No session can start in Claude Managed Agents (beta) until an agent exists for it to point to, which fixes the order of work in Java. Step one creates the agent, a persistent and versioned definition, through `client.beta().agents().create` with an `AgentCreateParams` object. Step two passes a `SessionCreateParams` object to `client.beta().sessions().create`. Because the agent is reusable, step one belongs in setup and out of the request path. Store the returned ID and repeat only step two:

```java
// storedAgentId came from client.beta().agents().create(...) during setup
var session = client.beta().sessions().create(SessionCreateParams.builder()
    .agent(storedAgentId)
    .environmentId(environment.id())
    .title("Review request")
    .build());
```